**Fix the cause, then retry the same command or sync**

Picture an Argo CD full sync, started after you cleared the stored domain of a Claude Enterprise MCP tunnel, in which setup doesn't pass. Recovery has two parts, in order. Resolve what went wrong, and sync again. Helm and Docker Compose installs recover the same way by rerunning their command. This applies to domain or ID corrections where the server certificate is setup-issued (release 3.0.0 or later for research preview tunnels), and the first part is known as correcting the setup error.